**Q: I was about to set the Anthropic Python SDK to its most verbose logging in our CI job, where the whole team reads the output. Any reason not to?**

Yes: debug output can expose things you don't want shared. The SDK logs through Python's standard library `logging` module, and the `ANTHROPIC_LOG` environment variable turns it on at one of two levels. With `info`, you get a line for each request. With `debug`, request bodies are logged as well, which means your prompts show up in the output, and the logs can include credentials.

```bash
export ANTHROPIC_LOG=debug
```

Use that setting only where the logs stay private. If the CI job merely needs a record of each request going out, set `ANTHROPIC_LOG` to `info` instead.